# Worked example: configuring one Claude Code self-hosted runner

A team on an Enterprise plan uses a Claude Code self-hosted environment (public beta on Team and Enterprise) and adjusts its runner, the process that executes cloud sessions. All five settings below are environment-only.

```bash
export SELF_HOSTED_RUNNER_HOST_CONFIG_DIR=/srv/runner/empty
export CLAUDE_RUNNER_FETCH_DEPTH=500
export SELF_HOSTED_RUNNER_MAX_LIFETIME_GRACE_MS=300000
export SELF_HOSTED_RUNNER_POST_TURN_SETTLE_MS=10000
export CLAUDE_CODE_DISABLE_BOOT_IDLE_REPORT=1
```

**No host configuration in sessions.** By default, `~/.claude` goes into the startup snapshot and is seeded into every session's `CLAUDE_CONFIG_DIR`. An empty directory turns seeding off completely. Any value, even the default path, also moves the `.claude.json` lookup for MCP seeding. Files added there later take effect after the runner restarts.

**Deeper history.** Fresh clones fetch at depth 500 instead of `50`. Writing `full` or `0` would fetch everything.

**A shorter ending.** The team runs with `--kill-session-after-min`. Once a session hits that limit, the runner now allows 5 minutes, down from the `900000` default, for a running turn to finish or the release to complete, and then terminates the session.

**A longer settle cap.** While a session's process reports a finished turn to Anthropic, the runner counts it as busy for the `--drain-wait-sec` drain for up to 10 seconds instead of the default `7000` ms. A value of `0`, or an unusable one, would revert to the default. This needs Claude Code v2.1.275 or later.

**More patience with resumed sessions.** A resumed session with nothing to run is released by the `--startup-timeout-min` limit rather than a shorter `--release-idle-session-min` limit. The `ready_idle_sessions` metric stays at `0`. This needs v2.1.337 or later.